A summary-only restart on the Claude API is a request whose history consists of one user message holding two things: the summary your code wrote and the next instruction. It carries no earlier thinking blocks. Models with preserved thinking, such as Claude Fable 5.1, run a prefix check that tests sent-back thinking against the conversation that produced it, and here the check has nothing old to reject. Thinking that Claude produces from this point on is valid. Keeping earlier turns after your own summary is different: their thinking fails the check.